**Troubleshooting: short chats are fine, long ones break after an overflow**

**Symptom.** On the Claude API with Claude Fable 5.1, conversations keep their reasoning until a request exceeds the context length and the app recovers. From then on, thinking blocks are dropped (`drop_block`) or requests fail (`error`).

**Background.** Claude Fable 5.1 has preserved thinking: the API recomputes what preceded each replayed `thinking` block and compares it with the block's `signature`.

**Check 1: the recovery path.** Context-length recovery after an error is history management, in the same family as sliding windows, keep-last-N, client-side summaries, "micro-compaction" of old tool results and media caps. Read it for anything that shortens, summarizes, reorders or rewrites messages already sent.

**Check 2: what follows a summary.** If recovery summarizes the history, determine whether any turns are replayed verbatim afterwards. The applicable fix recipe depends on that detail.

**Check 3: space-saving on thinking blocks.** Recovery code sometimes prunes content like this Python line:

```python
kept = [b for b in content if b["type"] != "thinking" or b["thinking"]]
```

It discards blocks whose `thinking` text is empty. Empty text is the default and the `signature` carries the reasoning, so this line filters real thinking blocks. The kept blocks must be a contiguous window of the original sequence: dropping from the front or the back is fine, while a gap in the middle fails the block after it.

**Check 4: the other handling faults.** Look for filtered `redacted_thinking` blocks, reordered blocks, and text stored truncated or re-wrapped. A modified thinking block is a separate 400. Also look for a retry that strips the blocks after a 400 and does not record having done so.